Timing decides how much a mid-session change costs on the Claude API. The request that follows a compaction, and the boundary between two conversations, are points where the prompt cache restarts in any case, so a new model or new top-level `effort` value is cheapest there. The request that triggers the compaction is the wrong place. A model switch loses the cache because caches are kept per model, and since each model has its own minimum cacheable prefix, short prompts need a fresh check of whether they cache.